**Q: Hi! I'm planning a little research assistant that has Claude fetch around 20 normal webpages and one academic PDF per run. Any rule of thumb for the token load?**

These typical figures for the Claude API web fetch tool will get you close:

- An average 10 kB webpage: about 2,500 tokens
- A large 100 kB documentation page: about 25,000 tokens
- A 500 kB research paper PDF: about 125,000 tokens

Twenty average pages work out to roughly 50,000 tokens, and the paper adds about 125,000, so plan on something near 175,000 tokens of fetched content per run. The single PDF outweighs all the pages together. These are approximations, and the `max_content_tokens` parameter lets you limit fetched content if that is more than you want to pay for.